**Q: What does the application.yml look like for the Java MCP chatbot with Brave Search, and what does it switch on?**

The Spring AI example puts its Model Context Protocol (MCP) client settings under `spring.ai.mcp.client` and the Anthropic key under `spring.ai.anthropic`:

```yml
spring:
  ai:
    mcp:
      client:
        enabled: true
        name: brave-search-client
        version: 1.0.0
        type: SYNC
        request-timeout: 20s
        stdio:
          servers-configuration: classpath:/mcp-servers-config.json
        toolcallback:
          enabled: true
    anthropic:
      api-key: ${ANTHROPIC_API_KEY}
```

These properties activate `spring-ai-starter-mcp-client`, which creates one or more `McpClient`s based on the server configuration. Here that configuration is `mcp-servers-config.json` on the classpath. The client is named `brave-search-client`, its type is `SYNC`, and its request timeout is 20 seconds. The API key value comes from `ANTHROPIC_API_KEY`.